Meko lets a user resume stored context over time, and it lets them switch between LLMs (large language models) and IDEs (integrated development environments) while picking up where they left off. Meko's Claude marketplace listing names three situations in which this helps: the user runs out of tokens, an LLM goes down for a while, or the user wants to use a different AI provider.